Video editors use Dmitri's review platform through its Claude connector. Short clips upload without trouble, but long footage is rejected as unauthorized, and his access tokens expire after ten minutes.

The cause lies in how he set up file transfers (the experimental MCP extension `io.modelcontextprotocol/files`). His targets, the objects that say where Claude sends or gets a file, set `credentials` to `"include"`, so Claude reuses the tool call's `Authorization` header. A large upload can reach the server 20 minutes after the tool call, still carrying that call's token. If the server can refuse the token by then, as Dmitri's does, large files should use `"omit"` with a URL that carries its own authorization, such as a short-lived signature. Large downloads should use `"omit"` too: with `"include"`, Claude gets the whole file in one `GET` and doesn't resume it.